**Which Automation Anywhere Code skill fits the task?**

Automation Anywhere Code is a Claude marketplace plugin for working with Automation Anywhere solutions in Control Room. This guide matches three common situations to the skill that the plugin's listing describes for each.

**The plugin has not yet been connected on this machine.** Use onboarding. It walks through a guided setup, needed once per machine, that asks for the Control Room URL, username and API key and then validates them. The setup links the build skill, which creates solutions, to a real Automation Anywhere Control Room tenant.

**An existing Process needs documentation.** Use explain. Given an Automation Anywhere Process, it writes a full Process Design Document in markdown that accounts for the Process and everything it calls. The saved code is its only basis, and the document includes the process flow and each decision.

**Lessons from past work should be reviewed, recorded or shared.** Use improve. It handles what the plugin, which the skill's description calls AA Code CE, has learned from your real work. That material includes errors that the plugin hit along with their true causes, as well as API behaviors, node shapes and platform quirks that it confirmed.

Separately from these skills, the plugin includes four hooks, each of which runs at a set moment. SessionStart runs when a session starts, UserPromptSubmit when a prompt is submitted, PreToolUse before a tool call, and Stop when Claude finishes responding.